# How to move a Claude Managed Agents agent to a self-hosted sandbox on the Claude API

These steps take an agent that runs in a cloud environment (an Anthropic-run container per session) and move its tool execution to your infrastructure. Claude Managed Agents is in beta.

**1. Leave the agent alone.** Model, prompt and tools are set on the agent rather than the environment, so the existing definition is reused. Your application's API key, your skills, your MCP servers and your memory stores carry over too.

**2. Create a `self_hosted` environment.** This is the first of three new pieces.

**3. Generate an environment key in the Claude Console.** The worker authenticates with it. Storing and rotating the key is your responsibility.

**4. Run a worker.** The worker is the program that executes the agent's bash and file tool calls on your machines and returns each result. As operator of its hosts, you harden the sandbox image, restrict outbound network traffic, and keep sessions isolated from one another.

**5. Point new work at the new environment.** Reference the ID of the `self_hosted` environment in new sessions and in deployments.

**6. Replace session resources.** Sessions that relied on `file` or `github_repository` resources need another route, because self-hosted sandboxes don't have them. Stage the input files and mount the repository yourself.

Two points differ on Claude Platform on AWS and Claude Models on Google Cloud (Anthropic managed). The worker there uses no environment key, so step 3 doesn't apply, and memory stores don't carry over.